Forcing a 16:9 screenshot into a 4:3 display resolution distorts it. Developers who want to avoid that, and to give the Claude 4.6 family or Claude Opus 4.7 as much visual information as possible, can compute a resolution per image: the biggest that fits the API limits at the native aspect ratio. Anthropic notes in its May 13, 2026 computer use guide that this adds slight complexity and only a modest accuracy gain over fixed 1280x720, though it spends the whole pixel budget. Anthropic names the technique "max API fit."